A ticket at a furniture retailer reads: "Connect the product-description generator to Claude Models on Google Cloud (Anthropic managed)." The Go developer assigned to it starts typing the `vertex` import remembered from an earlier project.

That import belongs to the Google-managed offering. For the Anthropic-managed one, the Anthropic Go SDK has a separate package, and its client is in beta:

```go
import "github.com/anthropics/anthropic-sdk-go/v2/googlecloud"
```

To construct the client, the developer calls `googlecloud.NewClient(ctx, cfg)` and passes a `googlecloud.ClientConfig` value as `cfg`. The workspace is supplied in one of two ways: by setting `WorkspaceID` on the config, or by setting the `ANTHROPIC_GOOGLE_CLOUD_WORKSPACE_ID` environment variable. The functions `vertex.WithGoogleAuth` and `vertex.WithCredentials` from the earlier project are the ones for Claude Models on Google Cloud (Google managed).